The auto mode classifier in Claude Code is a separate model that reviews most of Claude's actions before they run. It is designed to block actions such as these:

- Production deploys and migrations
- Force pushing
- Piping downloaded code straight into a shell
- Sending sensitive data to external endpoints
- Irreversibly destroying files that existed before the session

These are examples of what it stops. Auto mode's guardrails are still evolving, so the block and allow lists may change.